A staffing agency's developer maintains an internal shift-planning assistant on Claude Platform. He reasons that Anthropic's application site will reject the form if his organization doesn't qualify for the safeguards program, so he plans to submit it and see what happens. The organization has HIPAA readiness turned on.

The form isn't a reliable eligibility test. The Verification Portal, Anthropic's site for applying to programs, can accept an application from an organization that can't use what it applies for. Since review can take several weeks, the limits of Enterprise Frontier Safeguards (EFS, in beta) need checking before he submits anything.

One limit applies directly here: an organization with HIPAA readiness turned on can't get EFS. A successful submission from this organization wouldn't change that, so he should confirm such settings first.